**What each value proves in a Linked billing approval**

When a customer links a Claude organization to an app through Linked billing (Claude Platform OAuth, a beta whose endpoints and parameters can change), the app's back end and `auth.claude.com` exchange several values. Each has its own job.

**`state` and the PKCE code verifier.** The back end creates both when the customer clicks the link button, and keeps both on the back end, tied to the browser session and the customer's record. The verifier is a random secret showing that this back end started the approval. A matching `state` on the callback shows that the same browser came back.

**The code challenge.** The pushed authorization request, which opens the approval, carries a value computed from the verifier. In Python:

```python
code_verifier = secrets.token_urlsafe(64)
digest = hashlib.sha256(code_verifier.encode()).digest()
code_challenge = base64.urlsafe_b64encode(digest).rstrip(b"=").decode()
```

That string goes in `code_challenge`, next to `"code_challenge_method": "S256"`.

**The client assertion.** Beside `client_id`, the same request includes a JWT from your identity provider for the app's **Expected audience**. The JWT is the value of `client_assertion`, and `client_assertion_type` is `urn:ietf:params:oauth:client-assertion-type:jwt-bearer`. Python code can load it like this:

```python
Path(os.environ["CLIENT_ASSERTION_FILE"]).read_text().strip()
```

**`iss` and the code.** Once the customer approves, `auth.claude.com` redirects the browser with a code, which the browser brings to the back end. An `iss` of `https://identity.anthropic.com/users` shows that the callback came from Claude. If `state` or `iss` is missing or wrong, the back end stops. Otherwise it trades the code, along with the stored verifier, at `auth.claude.com` for the connection ID and OAuth tokens, and saves them.